A discussion group in the Model Context Protocol (MCP) community can continue indefinitely as long as it is successful. The one thing that ends it is a decision that it is falling short of expectations, and that decision belongs to community moderators or core+ maintainers. This is the retirement rule for MCP Interest Groups, set out in SEP-1302, the governance proposal created 2025-08-05 and preserved as a historical record.